# Slash commands in Claude Code's non-interactive mode

Adding `-p` (or `--print`) to `claude` runs Claude Code non-interactively, and command support in that mode differs from an interactive session. The commands fall into several groups.

**Skills and custom commands.** User-invoked skills work in `-p` mode, and so do custom commands. You run one by beginning the prompt with `/skill-name`. Skills that come from MCP servers are the exception and aren't supported.

**Terminal-only built-ins.** Some built-in commands run only in the terminal interface. `/login` is one of them, and commands of this kind aren't available under `-p`.

**Built-ins that take their value inline.** Five commands accept the value as an argument: `/model`, `/effort`, `/fast`, `/color`, and `/rename`. An example is `/model sonnet`. The `/mcp` command, given no argument, prints a text summary of MCP server status. Each of these forms remains subject to the availability notes of its command.

**Settings.** `/config` changes a setting when it receives a `key=value` pair, as in `/config verbose=true`.

**Output styles.** On Claude Code v2.1.269 or later, `/output-style <style>` switches to the named output style, while a bare `/output-style` lists the styles.

| Goal in `-p` mode | What to send |
| - | - |
| Run a user-invoked skill or custom command | a prompt starting with `/skill-name` |
| Pick a model | `/model sonnet` |
| Check MCP server status | `/mcp` |
| Change a setting | `/config verbose=true` |
| List output styles (v2.1.269 or later) | `/output-style` |
| Log in with `/login` | not available |